The Community general session was a 15-minute slot on the agenda of Code w/ Claude 2026 Tokyo. It was scheduled for 09:30–09:45 Japan Standard Time (JST) on the Founder stage, and the listed speaker was Boris Cherny of Anthropic. The session came directly after check-in and breakfast, which the agenda set for 08:30–09:30, and it preceded the 10:00 talks and workshop.